People can enter a product with their Claude account in two ways: by signing up from the developer's connector, or by signing in from the product. Both come after the developer has set up an OAuth app, the product's registration with Anthropic, for sign-in. The app becomes open to any Claude user by being published for review. These steps add Signing in with Claude, a Claude Platform OAuth beta feature, to a product.